For analyzing a PDF or extracting from it in Claude Desktop, four tool names are worth knowing: `pdf_analyze_tag`, `pdf_insight`, `pdf_document_extract` and `pdf_ocr`, where OCR means optical character recognition. They are among 22 tools named on one Claude marketplace plugin page. The plugin is an MCP (Model Context Protocol) server for the Avanquest PDF API, and its name is the Avanquest PDF API Extension.